**Q: Headline results from the Figma–Claude case study?**

Anthropic's case study of Figma, the design and development platform whose Figma Make product runs on Claude, listed four key results:

1. Designers, developers and product managers create working prototypes or apps in minutes, without writing code.
2. Teams explore more design and product ideas because time-consuming tasks are automated.
3. Non-designers can now visualize ideas, which brings more people into the design process.
4. Claude Sonnet consistently delivered on code quality, design intent and speed.

The fourth result names the Claude Sonnet model without giving a version number.